On the first day of a pilot, a budget analyst asks Claude to add a charting library and read a public web page, and both attempts fail. Nobody has yet filled in the list of sites that Claude's tools may reach. In Claude Desktop on Claude for Government, that list is the **Allowed network hosts** setting on the Config page, and when it is empty or unset, package installs and page fetches from the tools it governs fail. Those tools include Cowork's shell commands and web fetch in Chat and Cowork. An administrator fixes this by adding the needed hosts.

An empty list is not a total block on older releases. On Claude Desktop versions earlier than 2.37337.0, those tools can still reach the Claude for Government service address and, if a **Telemetry endpoint** is set on the Config page, that collector's host.